**Trying out a plugin's skill in Claude Code**

A way to test a plugin's skill is to talk as a user would. In a Claude Code session with the plugin loaded, bring up a situation the skill is meant for. For a skill that files expenses, tell Claude about a receipt you want reimbursed. Choose a situation the skill actually names, because Claude's decision to load a skill comes from one line in its `SKILL.md` frontmatter: `description`.